**New to the Admin API. What do I put in the payload to sign a Claude Enterprise member out everywhere, and how do I know it worked?**

Nothing goes in the payload. The beta endpoint `POST /v1/organizations/users/{user_id}/sign_out` takes no request body. It needs only the member's `id`, which you get by listing members with `GET /v1/organizations/users`.

In the Python SDK the method sits under `client.beta`, and the SDK sends the beta header for you. Use an Enterprise Admin API key with `write:members`:

```python
client = anthropic.Anthropic()

user = client.beta.organization.users.sign_out("user_01AbCdEfGhIjKlMnOpQrSt")

print(f"id: {user.id}")
```

A successful call returns 200 with the member object. Expect it to look the same as before: `role` and the other fields, such as `email` and `added_at`, are unchanged.